**Q: Calling Claude via bedrock-runtime. Where does the beta name for thinking progress updates go?**

**A:** In the request body. On Amazon Bedrock's bedrock-runtime, list the beta in the `anthropic_beta` array:

```json
{
  "anthropic_beta": ["thinking-display-updates-2026-08-18"],
  "thinking": {"type": "adaptive", "display": "updates"}
}
```

That fragment shows only the relevant fields. With `display` set to `"updates"`, a `thinking` block that has text is a progress update, which lets an agent loop count silent steps and remind Claude to report. The feature has beta status on bedrock-runtime and on each of these other platforms: the Claude API, Amazon Bedrock, Claude Platform on AWS, Microsoft Foundry, and Claude Models on Google Cloud in both its Anthropic managed and Google managed forms.